**Q: One of my tools peeks at `/etc/hosts` whenever it starts, and Claude Code reports a sandbox violation. If I use `sandbox.ignoreViolations`, that lets the tool read the file, doesn't it?**

It doesn't grant any access. `sandbox.ignoreViolations` affects reporting only: the Claude Code sandbox goes on refusing the access exactly as before. What changes is that the denial is no longer listed as a violation, and Claude doesn't see it either. The setting is meant for your situation, where you already expect a command to probe a path and be turned away, and the resulting report is just noise.

```json
{
  "sandbox": {
    "ignoreViolations": {
      "*": ["/etc/hosts"]
    }
  }
}
```